Half the cost is available on Claude Platform for jobs that can wait. An overnight run that classifies the day's support tickets has no user expecting an instant answer, so it can be processed at a 50 percent lower price, which leaves more of a Claude Max, Ultra, or Team plan's monthly API credits for other requests. The feature that provides this saving is the Message Batches API.